# How to capture an MCP Inspector load-test summary in a script

A load test in the MCP Inspector (`--method tools/call --load`) produces a final summary and running progress lines. These steps get the summary into a file in a shape that a script can rely on.

**1. Know which stream carries what.** On the command line, meaning the CLI or mcpdo, the summary goes to stdout. Progress lines go to stderr every `--load-progress` seconds and never reach stdout, so a redirect of stdout stays clean. `--quiet` silences them. The web client renders the summary as tables instead.

**2. Choose the shape explicitly.**

| Setting | Output |
| - | - |
| `--format text`, or no `--format` on a terminal | A short, readable table, coloured unless `NO_COLOR` is set; mcpdo prints the same table |
| `--format json` | The summary inside `{ "result": … }` |
| No `--format`, with stdout a pipe or file | The bare summary as pretty-printed JSON |

The last row exists so that scripts written against earlier releases keep working. Passing `--format json` states the choice outright:

```bash
mcp-inspector --cli <server> --method tools/call --tool-name search \
  --tool-arg query=mcp --load --load-duration 30 --format json > summary.json
```

Fields in `summary.json` then sit under `result`.

**3. Treat some blocks as optional.** `stoppedEarly`, holding a `reason` and a `detail`, is present when the run ended before its bounds. Mode-specific blocks are present only when their mode is on: `steps` for a scenario, `stages` for a stepped run, `intervals` and `warmup` for those flags, and `openLoop`, `connections`, `churn`, `fanout` and `workers`. A default run has none of these mode blocks, so test for a key before reading it.